Auto mode in Claude Code, where a classifier rather than the user reviews tool calls, lets Claude work autonomously for longer stretches, Anthropic said in August 2026. It argued that this makes models built for long-running work, like Claude Opus 5, more practical to leave running for hours on large tasks. Among Teams & Enterprise adopters, Anthropic reported, auto mode users shipped about 25% more PRs (pull requests). It named Adobe, Nuro, Gusto, and Garner Health as companies whose teams already ran auto mode as their production default.